**Letting sandboxed commands read a hidden credential location**

A sandboxed shell command in Claude Code may need a location such as `~/.aws`, which the Bash sandbox hides by default on macOS, Linux, and WSL2 from v2.1.341. For one location, put its exact path in `sandbox.filesystem.allowRead` in your user settings. To switch off the entire hidden list, use that same settings file and give the value `"none"` to `sandbox.credentials.preset`. Where an organization limits `allowRead` to managed settings, the change has to come from an administrator.